**Q: Crontab line for running the Cookbook's Agent SDK repo reviewer every night?**

Add this with `crontab -e` to run the Python script `scheduled_review.py` at 02:00:

```
0 2 * * * cd /srv/reviewer && . ./reviewer.env && flock -n -E 99 .review.lock .venv/bin/python scheduled_review.py /path/to/your/repo >> /srv/reviewer/review.log 2>&1 || echo "REVIEW-RUN-EXIT: $?" >> /srv/reviewer/review.log
```

The tail after `||` turns a failing exit status into a `REVIEW-RUN-EXIT` log line. Both redirects use the log's absolute path, so a marker never lands in a file relative to the directory cron starts in. Schedule it as the same user who did the first manual run, since the session transcript lives under that user's home.

One caution about `review.log`: findings quote repository content, so handle the log as you handle the repository it reviews, and rotate it like your other service logs.